Luis, a platform engineer at a media company on Claude Enterprise, ran a script over a list of Plugin IDs to make each one available to the design team. Most calls succeeded, but the one for a Plugin that a designer owns came back with 404, although the ID was typed correctly.

Ownership explains it. The Set Plugin Installation Setting endpoint of the Plugins API, `POST /v1/organizations/plugins/{plugin_id}/installation_settings/{target}`, is for organization-owned Plugins. A Plugin owned by an individual member has shares in place of installation settings, so there is nothing at this path to write, and the response is 404.

Luis splits his list by owner. Organization-owned Plugins go through the endpoint with the design team's RBAC Group ID as `target`. The member-owned one is removed from the script, since shares rather than installation settings apply to it.